Before her team spends a sprint on speed, an engineering manager at a warranty company wants measurements from a tool-using agent that resembles hers, rather than timings of one-line prompts.

The Claude Cookbook "Latency Optimization on the Claude API" (November 2, 2026) measures each latency lever on a desk agent for Acme Insurance, a fictional insurer. The set has 154 tasks across three jobs: letters, quotes and pre-screens. Every task offers the same eight simulated tools, five that look things up and three that record the graded answer. Evidence comes from live demo cells that can be rerun and from a recorded sweep of those tasks under 33 configurations of Claude Opus 5.5, Claude Sonnet 5.5 and Claude Haiku 5.5. Running the Python notebook top to bottom costs about $20 in API credits, and results may not replicate because latency changes with service conditions.